How long a Claude for Government user can stay inactive in the app before being signed out depends on the agency, which chooses the inactivity period. Reaching the end of that period closes the app session. A user who returns to find a new sign-in request after time away is seeing how Claude Desktop responds to a session that ended this way.